Months ago, a lab manager worked out a dilution scheme with Claude. She now needs it again and has been scrolling through old conversation titles, opening them one at a time and guessing which holds the numbers.

If she is on a paid plan, she can hand the hunt to Claude, because on paid plans Claude can search a user's past chats. That ability comes in addition to Claude's memory, the notes Claude takes on what she tells it and brings into later chats while memory is turned on. The distinction is useful here: Claude chooses what is worth keeping in memory, so a particular dilution scheme may not have been noted. Asking Claude to look through her earlier conversations for the scheme goes to the chats themselves.